# Dialogue: Tool Runner or a hand-written loop for a Claude inventory assistant

**Priya:** The assistant runs on `claude-opus-5-6` through the Claude API. One response often asks for several tools, each as a `tool_use` block. Do I write the dispatcher myself?

**Marek:** Start with the SDK Tool Runner. It is the recommended route for most applications. It handles responses with multiple tool calls and formats the results, so that code never has to be written.

**Priya:** When would I skip it?

**Marek:** When you need direct control over how calls run, meaning custom batching, ordering or error handling. What are your custom tools?

**Priya:** `check_stock` only reads. `reserve_item` and `release_item` both change the same counts.

**Marek:** The stock checks are independent and read-only, so running them concurrently is usually safe and cuts latency. The other two have side effects and share state, and their order matters. They might be better run one after another. If you want that split under your own control, use the manual pattern.

**Priya:** Then I could send each reservation's result as soon as it completes?

**Marek:** Collect them first. The next user message carries one `tool_result` block for each `tool_use` block, all together, however you executed the calls.

**Priya:** I also want to add a line saying which warehouse was queried.

**Marek:** Place that text after the last `tool_result`. A single message and results ahead of text are the two formatting rules that keep parallel tool use working.